Creating a federation issuer, a service account, and a federation rule can be handled in one pass, followed by an end-to-end check that the connection works. An administrator who wants to manage those Workload Identity Federation resources from code uses the Admin API. One who prefers a guided flow in the Claude Console opens `platform.claude.com/keys/workload-identity`, the Workload identity page, and starts the **Connect workload** wizard.